**Briefing: Verifying an MCP Evaluation File**

*Subject.* The MCP Server Evaluation Guide in Anthropic's mcp-builder skill requires a verification pass after an evaluation has been written. An evaluation is an XML file of `<qa_pair>` elements, each a question with its expected answer, used to test whether a language model can work with the tools of an MCP server.

*Procedure.* The guide sets out five steps for the author:

1. Examine the XML file to understand its schema.
2. Load each task instruction and find the correct answer by solving the task yourself with the MCP server and its tools.
3. Flag any operation that requires WRITE or DESTRUCTIVE actions.
4. Accumulate the correct answers and replace the incorrect ones in the document.
5. Remove every `<qa_pair>` that requires WRITE or DESTRUCTIVE operations.

*Order of work.* Tasks should be solved in parallel to avoid running out of context. Answers are then gathered together, and the file is changed at the end.

*Related advice.* Two of the guide's seven tips for quality evaluations bear directly on this pass: verify answers by solving the questions yourself with the server's tools, and parallelize where the opportunity arises, which speeds up the process and manages context. The other five concern how questions are written and improved. The author should think hard and plan ahead before generating tasks, focus on realistic use cases that humans would actually want to accomplish, create challenging questions that test the limits of the server's capabilities, ensure stability with historical data and closed concepts, and iterate and refine based on what the process teaches.